An application that needs a whole repository scanned in parallel by a Claude Managed Agents (beta) agent does not author a workflow and does not trigger one programmatically. It explains the job, and the agent, with dynamic workflows turned on, takes over from there by judging whether a run is needed and composing the workflow. No API call starts a run. The event that carries the job description to the agent is the `user.message`.